**Checking the status of MCP servers from a Claude Code session**

Suppose you are troubleshooting Claude Code and want to know the state of your MCP servers, the servers that implement the open MCP standard. You can get that status from within Claude Code, without leaving the session you are working in. The command that reports it is `/mcp`, entered at the Claude Code prompt.